An operations manager at a design studio wants to send a welcome note to the colleagues who most recently joined the studio's Anthropic organization. His script takes the first few names from the member list, and it keeps returning the longest-standing members.

The ordering explains the result. In the Claude Compliance API, `GET /v1/compliance/organizations/{org_uuid}/users` (List organization users) returns a `data` array of current organization members sorted by organization join date in ascending order. The earliest joiners come first and the latest come last.

To find the newcomers, his script should read the end of the list. If the response's `has_more` field is true, more records follow, so it must pass the `next_page` token as the `page` query parameter until it reaches the final page, whose last entries are the most recent joiners.